Claude Max, Ultra, and Team plans are never charged for Claude API usage. These plans deliver monthly API credits to a linked Claude Console organization, which spends the included credits first and purchased credits second. Once both are gone, the organization's API requests stop until the next monthly API credits arrive, and nothing is added to the subscription bill. One exception to the stop applies: an organization invoiced through Anthropic sales has its usage beyond the API credits billed as usual.